**Q: I'm new to Claude Managed Agents. What goes into creating an agent, and what should I keep from the response?**

A: An agent is a versioned object that you create once, either with `POST /v1/agents` and a JSON body or with the `ant` command-line tool. Two fields are required: `name` and `model`. The optional fields are `system`, `tools`, `mcp_servers`, `skills`, `multiagent`, `description` and `metadata`. Anthropic's launch-your-agent skill shows the CLI form this way:

```bash
ant beta:agents create --name "..." --model '{id: claude-opus-5-5}' \
  --system "..." --tool '{type: agent_toolset_20260401}'
```

From the response, save both the `id` and the `version`. The version number starts at 1.